Developers who want cloud recording controls in a React app built on the Zoom Video SDK for Web can start from a ready TypeScript example. It needs two inputs: the SDK client (`client: typeof VideoClient`) and a flag for whether the user is host (`isHost: boolean`), with `VideoClient` and `RecordingStatus` both imported from `@zoom/videosdk`. The example is the `RecordingControls` component, found in the recording guide of the partner-built Zoom plugin's video-sdk skill in anthropics/knowledge-work-plugins.

```typescript
interface RecordingControlsProps {
  client: typeof VideoClient;
  isHost: boolean;
}

export const RecordingControls: React.FC<RecordingControlsProps> = ({ 
  client, 
  isHost 
}) => {
  // ...
};
```